**Q: Is a Managed Agents session hands-off once the agent's scripts start, or can my app still intervene? Our data import takes a long time and I don't want users stuck watching.**

Your app can step in. In Claude Managed Agents, which is in beta and uses the `managed-agents-2026-04-01` header, a session with async tools stays steerable while the agent's scripts and tool calls are open. During that import your client can send the agent a message, ask it for a report on progress, end some or all of the work early, or reconnect to the session after losing its connection. Two things must exist first: the session itself, and a client that answers the session's tool calls.